**Q: I'm new to all this. I assumed AppTweak has a single AI plugin that covers both building on its API and analyzing its data. Is that how it works?**

No, AppTweak has two AI plugins, each aimed at a different job. AppTweak API is the one for developers building on the AppTweak API. The other, called simply the AppTweak plugin, is for interactive analysis of AppTweak data. The AppTweak API plugin, listed in the Claude marketplace, includes a component named `apptweak-api-guidance` that explains both plugins and when each applies. If you are writing code against the API, AppTweak API is the match; if you want to analyze AppTweak data interactively, that is the purpose of the AppTweak plugin.